To generate documentation for a file chosen at the moment a Claude Code slash command is invoked, the path cannot be fixed in the prompt. The user supplies it as the first argument instead, and placing the `@` file-reference symbol before `$1` includes that file's contents.

```markdown
---
description: Document file
argument-hint: [file-path]
---

Generate documentation for @$1
```

In the plugin-dev command-development skill's README (anthropics/claude-plugins-official), this `@$1` pattern appears under the heading Command with File Reference.